Prompt and tool call inspection can stop in a Claude Enterprise organization using Inference hooks even when only file checks are going wrong. If the AI security server keeps failing to return verdicts on file frames, those failures accumulate in the same place as failures on the other two frame kinds; only the **Test connection** prompt is left out of the tally. The reason is that all three kinds use one circuit breaker, the mechanism that halts enforcement after sustained webhook failures.